Amara manages the books for a family investment office and wants to connect an exchange account to Tres Finance. She expects a dropdown of supported exchanges, but there is nothing to choose from.

The tres-wallets-upload skill, part of the TRES Finance plugin for Claude Code, tells Claude to fetch the list of validated exchanges live from TRES MCP and never to hardcode it:

```graphql
query GetAllValidatedExchanges {
  ledgerFilters {
    allValidatedExchanges {
      id
      displayName
    }
  }
}
```

Normally the results are sorted A-Z by `displayName` and shown as a dropdown. When `allValidatedExchanges` returns empty, the skill tells Claude to fall back to informing the user and linking to https://help.tres.finance. Because the skill forbids a hardcoded list, no stored set of exchanges fills the gap. Amara is told what happened and is given that link to follow.